**Briefing: reading an entity compliance report**

Report mode in the entity-compliance skill (corporate-legal plugin, anthropics/claude-for-legal) surfaces upcoming filing deadlines from the skill's compliance tracker file and flags overdue items. Without a window specified, it looks 90 days ahead. The command accepts four windows:

```
/corporate-legal:entity-compliance --report [--days 30|60|90|180]
```

The report is headed with the date and company name and is divided into six sections.

1. **Overdue.** Entity, state and filing type, with the date the filing was due.
2. **Due within N days.** The same details with the upcoming date and the registered agent.
3. **Recently filed.** Filings made in the last 90 days, with the filing date.
4. **Unknown status.** Items with no information, to be confirmed with the registered agent.
5. **Agent-managed.** Entities listed by country whose filings are handled by a local agent, each with a note to confirm status directly with that agent. An entity that has no local agent recorded is flagged so that one can be added with `--update`.
6. **Good standing.** The date of the last confirmation, the number of entities out of the total with confirmed good standing, and a list of entities not confirmed in the last 12 months.

For larger portfolios the skill adds an offer. When the tracker covers more than about 10 entities, or at any time the user asks, Claude is told to offer a dashboard. That dashboard shows counts by filing status (overdue, due soon, filed, unknown), counts by good-standing state, and a sortable entity table giving jurisdiction, filing type and next due date.